On large repositories, a new worktree can be checked out in parallel, provided git is version 2.32 or later, and this shortens startup with Claude Code's `--worktree` flag. Separately, OAuth client registration with a remote MCP server requiring sign-in is now held back until the moment the user authenticates. Both improvements shipped in Claude Code 2.1.265.